**Does my shell environment affect a Docker Compose rollback?**

*I keep an Anthropic API key exported in my terminal for other projects. Surely that can't touch a rollback of self-hosted Claude Managed Agents?*

It can. Compose hands those values to your server, and the server uses them for its model calls. Clear them first:

```bash
unset ANTHROPIC_BASE_URL ANTHROPIC_API_KEY ANTHROPIC_AUTH_TOKEN
```

Two other variables may need setting in that terminal. A stack with extra Compose files needs all of its files named in `COMPOSE_FILE`, counting `docker-compose.yml` and any `docker-compose.override.yml`:

```bash
export COMPOSE_FILE=docker-compose.yml:docker-compose.egress.yml
```

And when the stack runs under a custom project name, export that name as `COMPOSE_PROJECT_NAME`.